# Incident review: a replay rejected with `thread_unsupported_request`

**System.** A trip-planning chat service streams Claude Messages API responses over message threads (beta, header `message-threads-2026-08-12`), where the server holds the conversation and each continue request carries only new messages. The service set prompt-cache breakpoints by hand: one `cache_control` on `system`, one on `tools`, and one on the last block of each new user message.

**What happened.** A continue stream dropped before `message_stop`. The service did the right thing first and sent the same continue request again. The answer was `thread_already_continued`. For that code, and for `thread_continue_in_flight`, the recovery after a dropped stream is a replay: the full conversation in a new create request. The replay itself then failed with a 400 `thread_unsupported_request`.

**Cause.** The saved history still had a breakpoint on each of three user messages. Added to the `system` and `tools` breakpoints, that made five. A request with `thread` may carry at most 4, and the fifth is rejected. A top-level `cache_control` would count toward the 4 too, and the create request's `system` and `tools` breakpoints count again on every continue request.

**Fixes.**

1. The replay code now strips `cache_control` from earlier messages and keeps one on the last block. Within a running thread there is no such cleanup, since a breakpoint can't be moved or removed once sent.
2. New conversations use a top-level `cache_control` in place of the per-message markers. It is a fixed field, so the service sends it on every request of the thread, and the API applies it to the last cacheable block of that request's `messages`.
3. The dashboard notes that short chats stay uncached until the conversation plus `system` and `tools` reaches the minimum cacheable length.